**Q: In openshell-policy, a prover result of `inconclusive` counts as a failure, right?**

Yes. The openshell-policy reference in anthropics/claude-quickstarts uses NVIDIA OpenShell's prover (`openshell-prover`) to show that a sandbox policy allows nothing beyond the ceiling, the signed file stating the most network access a kind of agent may ever hold. A single result passes a proof: `within_boundary`. The other five all fail, namely `exceeds_boundary`, `unsupported`, `inconclusive`, `invalid_input` and `error`. An undecided answer is therefore never taken as approval. The result alone is not enough either, since the exit code must agree with it.